**Review of a migration plan: from Cowork only to Chat and Cowork unified**

An admin at a Claude Enterprise organization that runs Cowork without Chat drafted this plan for adopting the new unified Claude experience, whose admin setting is Chat and Cowork unified:

1. Turn on Chat and Cowork unified.
2. Confirm the role list unchanged, since the Contractors role was already turned off.
3. Turn Cowork off the same day.
4. Have members export old tasks later and reopen them.

**Step 1 skips prerequisites.** An organization with Cowork only, or with Cowork and Cowork in the cloud, turns on the Chat capability first. Cloud code execution and file creation has to be on too, as it does for Chat-only organizations and for those with Chat and Cowork. A Chat-only organization, by comparison, wouldn't need to enable Cowork or Cowork in the cloud.

**Step 2 would grant Contractors access.** The list opens with every eligible custom role selected, even one where the setting was turned off. A role is eligible when it has both Chat and code execution selected, and roles missing either are grayed out. Contractors has both, so the Owner or Primary Owner must clear it before confirming.

**Step 3 is premature.** Members still use earlier Cowork tasks that ran on their computers. With Cowork off for their role or the organization, those tasks open read-only and scheduled tasks on those computers stop. Cowork should stay on at both levels while the tasks are needed. Cowork in the cloud isn't required for them.

**Step 4 has the order and the result wrong.** Members type `/export` in each task worth keeping before Cowork goes off. The result is a zip file of the transcript, for reference only, which can't be reopened as a task.